A support team that wants to sort its inbox and prepare ticket responses from Claude, while keeping a person's sign-off before anything reaches a customer, can use the Gleap plugin. Its listing on the Claude marketplace (claude.com/marketplace/plugins/gleap) describes it this way: "Work your Gleap support queue from Claude: triage the inbox and draft grounded replies to tickets, sent only after you approve them."